The context window on the Claude Platform reaches up to 1 million tokens, which Anthropic says supports more comprehensive and data-intensive use cases. Two features help manage that context. Compaction automatically summarizes older context when token limits are approaching. Context editing automatically clears tool calls and their results.